A developer calling `claude-opus-5`, `claude-opus-5-5`, `claude-opus-5-6`, `claude-sonnet-5-5`, `claude-sonnet-5-6`, `claude-fable-5`, `claude-fable-5-1`, `claude-fable-5-2`, `claude-mythos-5-1` or `claude-mythos-5-2` can let the API hand a refused request to a different model. Two pieces are needed: the `server-side-fallback-2026-07-01` beta header, and a `fallbacks` field in the `beta/messages/create` request. Both the Claude API and Claude Models on Google Cloud (Anthropic managed) offer this in beta, under the name server-side fallback.